**I figured I could write a Claude skill that pulls today's numbers from our CRM. How do I make the skill connect to it?**

You can't, at least not with the skill alone. A custom skill is a folder with a `SKILL.md` file of instructions, plus optional scripts and reference files, and it has no way to reach another service by itself. Live data from an outside service is the job of an MCP connector, which gives Claude access to that service. The two work together well, though. Once the connector provides access to your CRM, a skill can tell Claude how to use that connector, for example how your team wants the numbers pulled and presented. The connector reaches the service, and the skill carries the instructions for using it.